**Best moment in the UX to create the Verification Portal link?**

*Designing onboarding for our Claude-powered product. Options: at account creation, in a follow-up email, or from a settings page. Which fits?*

Choose the settings page, with the link created when the customer clicks a button there. An enrollment link, which lets an end customer link their user profile to their Anthropic organization, works for only about an hour. The exact cutoff is the `expires_at` time in the response.

That short life rules out creating it in advance and placing it in an email that may be read later. Generate it at the moment the customer asks for it. Within the valid window the link can be opened more than once, so a second visit before `expires_at` needs no new link.